Lena's agent writes property listings for a lettings agency from notes that staff supply, so the job has no need for the internet. She disabled searching and considered the matter closed. A teammate reviewing her request noticed that fetching pages was still left on by the default.

The built-in toolset of Claude Managed Agents (beta, `anthropic-beta: managed-agents-2026-04-01`) treats `web_fetch` and `web_search` as two distinct tools, each configured under its own name. Switching both off therefore takes two objects in `configs`, the per-tool settings array of the `agent_toolset_20260401` entry:

```json
{
  "type": "agent_toolset_20260401",
  "default_config": { "enabled": true, "permission_policy": { "type": "auto" } },
  "configs": [
    { "name": "web_fetch", "enabled": false },
    { "name": "web_search", "enabled": false }
  ]
}
```

Lena sends this in the `tools` array of `POST https://api.anthropic.com/v1/agents`. Either tool should be set to `"enabled": true` only when the job as described needs the web.